**A loop that breaks on some parts of the reply**

An operations engineer at a logistics firm is gathering every page reference from Claude's answers about a PDF handbook. His Python loop assumes each part of the reply has references attached, and it fails on the short linking phrases between claims.

In the Claude API's citations feature, an answer arrives as several content blocks, and not every block has citations. Code using the Python SDK should check each block first, confirming that the attribute exists and holds something. It can then filter on `page_location`, the citation type for PDF documents:

```python
pdf_citations = []
for content in response.content:
    if hasattr(content, "citations") and content.citations:
        for citation in content.citations:
            if citation.type == "page_location":
                pdf_citations.append(citation)
```

Here `response` is the result of `client.messages.create` with `"citations": {"enabled": True}` on the PDF's document block. The type check leaves out citations to plain text or custom content documents, which use other location formats.